**No Helm release here, just manifests and `kubectl apply`. I can't tell which certificate type our MCP tunnel has. Which correction path is mine?**

The own-certificate path. A Claude Enterprise MCP tunnel installed with `kubectl apply` always uses your own server certificate, so the setup component doesn't run while you correct the tunnel domain or ID, and the steps for removing the stored domain aren't yours to follow.

With the wrong value already edited, three things remain for deployment:

1. Check the server certificate against the correct domain.
2. If a check fails, renew the certificate for that domain.
3. Apply the change in the cluster.

Afterward, test the tunnel with a tool call. Wherever `kubectl apply` (including Kustomize) has no instructions of its own, follow the Helm ones.